**Cleaning up leftover plugin dependencies in Claude Code**

Plugin dependencies that Claude Code installed automatically can end up orphaned. The April 28, 2026 release, version 2.1.121, provided two ways to clear them. During an uninstall, `plugin uninstall --prune` makes the removal cascade to those dependencies. As a standalone cleanup, the command to run is `claude plugin prune`.